**Avoiding a repeat of the ingestion job**

Contextualization, in which Claude writes a description for every chunk, is meant to be a one-time cost when the vector database is built. The Python code in the Claude Cookbook contextual retrieval guide (September 13, 2024) runs it only when no earlier result is available: nothing is held in memory and no saved file sits at `./data/{name}/contextual_vector_db.pkl`. A saved file is loaded in place of new API calls, even if a dataset argument is passed. After a fresh run, the chunks are embedded and written out. This decision logic lives in `ContextualVectorDB.load_data`.

```python
self.db_path = f"./data/{name}/contextual_vector_db.pkl"

self._embed_and_store(texts_to_embed, metadata)
self.save_db()
```